**What is outreach-composer specifically told to avoid when it writes sales emails?**

The outreach-composer skill in Anthropic's small-business plugin has a "what not to do" list with six items for Claude:

- Writing before learning the owner's voice, since everything downstream depends on it.
- Opening with flattery about the prospect's business, which the skill calls the single clearest tell.
- Sending a follow-up that says only "checking in."
- Merging a company name into a template and calling it personalized.
- Sending anything without explicit approval for that batch.
- Claiming results that the owner has not actually produced.

On the last item, the skill says that invented case studies in outreach are a serious problem, not an exaggeration.